**Q: After the legal-clinic interview finishes, what actually ends up in the profile it saves?**

The `cold-start-interview` skill of the legal-clinic plugin in anthropics/claude-for-legal writes a practice profile that follows the CLAUDE.md template. It has six key sections:

- **Clinic profile:** name, school, practice areas, jurisdiction and student count.
- **Supervision style:** which of the three models (formal review queue, configurable flags or lighter-touch), with flag triggers if applicable.
- **Practice-area templates:** intake templates and document templates per area.
- **Jurisdiction:** state, courts and local rules ingested.
- **Semester:** when students turn over.
- **Handbook path:** where the ingested handbook lives.

The file is written to `~/.claude/plugins/config/claude-for-legal/legal-clinic/CLAUDE.md`, so other skills read the same clinic context.